**Authorization for our self-hosted Claude Managed Agents deployment goes through a service we run. It's separate from the server, so the 0.20.0 upgrade shouldn't touch it, correct?**

It needs attention even though it's separate. A deployment with its own authorization service has to update that service's rules, and also its settings, for 0.20.0.

Leaving them unchanged can go wrong in two ways. Either the server doesn't start, or the existing rules allow more than you intend. A server that starts is therefore no proof that the rules are right. Put settings changes only in the new release's files, because the old release doesn't start with a setting that it doesn't support.